**Tidying a mailbox and calendar before leave**

Before two weeks away, a grants analyst wants Claude Desktop to trash old newsletters, set an out-of-office message and decline the meetings she will miss. These three jobs map to three separate write permissions in the Microsoft 365 connector for Claude for Government.

- `Mail.ReadWrite` covers the newsletters. Claude can create, edit and delete drafts; trash, restore and delete messages; mark messages read or unread; and apply or remove categories on messages.
- `MailboxSettings.ReadWrite` covers the away message. Claude can configure automatic replies, create and delete the member's mail rules, and manage categories.
- `Calendars.ReadWrite` covers the meetings. Claude can create, update, delete and respond to calendar events.

Her administrator selects each one under **Access** on the **Microsoft 365** card of the Config page and has it added and approved on the Entra app registration. Claude Desktop offers a write action only when its permission is selected there.